**Four things to settle before writing Go code against the Claude API**

*What can the Go SDK do?* It calls the Claude API, and it offers tool use through `BetaToolRunner`, which is in beta. The Agent SDK is a separate matter: it is not yet available for Go, so a design that depends on it cannot be carried out in Go for now.

*Which module goes into the project?* The module path ends in a major-version suffix, and the suffix is part of the path both on the command line and in imports.

```bash
go get github.com/anthropics/anthropic-sdk-go/v2
```

Importing `github.com/anthropics/anthropic-sdk-go/v2` gives you the package named `anthropic`. Options for configuring the client live one level down, in `github.com/anthropics/anthropic-sdk-go/v2/option`.

*Where do credentials come from?* A client built with no arguments looks them up in its environment.

```go
client := anthropic.NewClient()
```

Any one of three things satisfies it: an `ANTHROPIC_API_KEY` variable, an `ANTHROPIC_AUTH_TOKEN` variable, or a profile created by running `ant auth login`. A program that relies on one of these needs no client options to authenticate.

*What does a request look like?* The method that sends a message is `client.Messages.New`. Its first argument is a context, for which `context.Background()` will do, and its second is an `anthropic.MessageNewParams` struct. It hands back two values, the response and an error. A basic request fills in three fields of the struct: `Model` names the model, `MaxTokens` holds the token limit, and `Messages` carries the conversation.

```go
response, err := client.Messages.New(context.Background(), anthropic.MessageNewParams{
    Model:     "claude-opus-5-6",
    MaxTokens: 16000,
    Messages: []anthropic.MessageParam{
        anthropic.NewUserMessage(anthropic.NewTextBlock("Name three rivers in Europe.")),
    },
})
```